**Most expensive sessions (Claude Enterprise smart reports)**

"Most expensive sessions" is the smart report section that lists where spend concentrates. Smart reports are a Claude Enterprise feature that analyzes how a team uses Claude, including what the work costs at list price. Claude reads a sample of transcripts within the scope chosen for the report, such as a team, a set of products, and a time range of up to the last 28 days.